**Why does our Claude CMEK runbook have `add-iam-policy-binding` in it twice? Is one a duplicate I can delete?**

Keep both, because each grants a different role. For customer-managed encryption keys (CMEK) with Google Cloud KMS, Anthropic's service account needs two roles on the key, and the gcloud CLI steps add them one command at a time:

```bash
gcloud kms keys add-iam-policy-binding <your-key-name> \
  --project=<your-project-id> \
  --location=<region> \
  --keyring=<your-keyring-name> \
  --member="serviceAccount:anthropic-cmek-client-us@gcp-anthropic-cmek-clients.iam.gserviceaccount.com" \
  --role=roles/cloudkms.cryptoKeyEncrypterDecrypter
```

```bash
gcloud kms keys add-iam-policy-binding <your-key-name> \
  --project=<your-project-id> \
  --location=<region> \
  --keyring=<your-keyring-name> \
  --member="serviceAccount:anthropic-cmek-client-us@gcp-anthropic-cmek-clients.iam.gserviceaccount.com" \
  --role=roles/cloudkms.viewer
```

Only the `--role` value changes between them. Use exactly this service account address, never one sent by email or chat.